**There seem to be two AI-sounding getters in the Zoom Windows Meeting SDK, one for AI Companion and one for smart summary. What's the status of each?**

AI Companion features go through `IMeetingAICompanionController`, which the meeting service (`IMeetingService`) returns from `GetMeetingAICompanionController()`. The smart summary getter, `GetMeetingSmartSummaryController()`, is marked deprecated in the controller list of the Zoom plugin's architecture guide, a list written as of SDK v6.7.2 and kept in Anthropic's knowledge-work-plugins repository. The AI Companion entry in that list carries no deprecation mark. Getting its controller looks like this:

```cpp
IMeetingAICompanionController* aiCtrl = meetingService->GetMeetingAICompanionController();
```